A shared `AnthropicClient` may serve many parts of a C# application, so altering its timeout or base URL for a single Claude API request should leave the other callers unaffected. The Anthropic C# SDK handles this with a temporary modified configuration placed in the call chain:

```csharp
var message = await client
    .WithOptions(options => options with
    {
        Timeout = TimeSpan.FromSeconds(42),
        BaseUrl = "https://example.com",
    })
    .Messages.Create(parameters);

Console.WriteLine(message);
```

Nothing about the original client or service changes. The method responsible is `WithOptions`.